An engineering lead is onboarding a new hire to a language-tutoring app that runs custom video lessons on iPhones. The new hire sees a folder of guides and asks which to open first.

The `zoom-video-sdk-ios` skill, in the partner-built Zoom plugin of Anthropic's knowledge-work-plugins repository, covers the Zoom Video SDK for native iOS apps and settles the question with a numbered "Start Here" list:

1. `ios.md`
2. `concepts/lifecycle-workflow.md`
3. `concepts/architecture.md`
4. `examples/session-join-pattern.md`
5. `scenarios/high-level-scenarios.md`
6. `references/ios-reference-map.md`
7. `references/environment-variables.md`
8. `references/versioning-and-compatibility.md`
9. `troubleshooting/common-issues.md`

The new hire begins with `ios.md`, then reads the two concept files on lifecycle workflow and architecture. The example of joining a session comes next, followed by high-level scenarios and three references. Troubleshooting of common issues closes the list.